**Telling Claude something to keep for a Slack channel**

Any person in a Slack channel can give Claude a fact to hold on to or correct something it has saved, just by saying so in a message. Asking "what do you remember about this channel?" shows what is stored. Claude Tag keeps these saved facts in channel memory. Custom instructions outrank that memory, so standing guidance written for the scope carries more weight than anything a member told Claude to remember.